`process.stdout.write()` is the call to use for printing streamed Claude text to a terminal with the Anthropic TypeScript SDK. Each text delta, a small piece of the response, is written the moment it arrives, so output is displayed immediately.

```typescript
const stream = client.messages.stream({
  model: "claude-opus-5-6",
  max_tokens: 64000,
  messages: [{ role: "user", content: "Write a story" }],
});

for await (const event of stream) {
  if (
    event.type === "content_block_delta" &&
    event.delta.type === "text_delta"
  ) {
    process.stdout.write(event.delta.text);
  }
}
```

The loop selects `content_block_delta` events that carry a `text_delta` and passes their `text` field to standard output.